Strict tools are tools defined with `strict: true`, which holds their inputs to their schemas as part of structured outputs in the Claude API. On Claude Opus 5.6 and Claude Sonnet 5.6, a request can have up to 256 of them. The figure is a per-request maximum, and it counts tools that carry the `strict: true` setting.